Code execution and file creation gives Claude a sandboxed computing environment, and that environment offers a way to work with very large PDFs. The feature's normal maximum is 30MB per file for uploads and downloads, but Claude can process PDFs above 30MB through the computing environment without loading them into the context window. The feature is available on Free, Pro, Max, Ultra, Team and Enterprise plans in the Claude web, desktop and mobile apps.